Tomás writes internal tooling for a logistics company and wants to test a plugin catalog he is building before he pushes it anywhere. He pointed Claude Code at the `README.md` in his catalog folder, and the add failed with `File path must point to a .json file (marketplace.json)`.

A marketplace is the catalog that Claude Code installs plugins from. When it is added from a local path, Claude Code takes one of two things: a directory that holds `.claude-plugin/marketplace.json`, or a path to a `.json` file. Any other kind of file produces the error Tomás saw. Either of these forms works for him in a session:

```text
/plugin marketplace add ./my-marketplace
/plugin marketplace add ./my-marketplace/.claude-plugin/marketplace.json
```

The first form works only if the directory contains `.claude-plugin/marketplace.json`.